`claude-fable-5-2`, `claude-mythos-5-2`, `claude-fable-5-1`, `claude-mythos-5-1`, `claude-fable-5`, `claude-mythos-5`, `claude-opus-5-6`, `claude-opus-5-5`, `claude-opus-5`, `claude-sonnet-5-6`, `claude-sonnet-5-5`, and `claude-haiku-5-5` share one listing on Claude Platform. These twelve model IDs are the supported models for the feature in which a safety classifier can decline a request and an app can send that request to another model. The feature is named refusals and fallback.